Launch day is close for a wedding seating-chart agent whose commands are meant to run with no network, and its engineer asks what remains to be tested. The agent runs on self-hosted Claude Managed Agents on Kubernetes with `egress.mode: closed`. Two network paths need a check before the sandboxes, the pods that run the agent's tools, do real work.

The first is ping. Some network plugins let pings bypass network policies, and code can then send data to any address inside one. That leak is possible whichever `egress.mode` is set.

The second is cluster DNS. A network policy that grants it to all pods lets sandboxes send data out in lookups. In `closed` and `gateway` modes, exclude pods labeled `anthropic.com/role: sandbox` from any such policy.